"The account does not match your organization" can appear while you import data from Claude for Government Web, the web app, into Claude Desktop connected to Claude for Government. The likely cause is that you signed in with a different account or a different organization. To fix it, click **Sign in** in the import dialog again, and use your work account in the browser tab.